**Q: Hi! I'm piecing together cloud platform support in the Anthropic TypeScript SDK. When did Bedrock get messages, and is Vertex still a private beta? I also want token counting there.**

Bedrock got the messages API in version 0.16.0 of the Anthropic TypeScript SDK (`anthropic-sdk-typescript`), released on 2024-03-04.

Vertex left private beta long ago. Version 0.19.0 (2024-03-19) noted that the Vertex API was no longer in private beta, and it added support for overriding Google auth. Token counting on Vertex came in version 0.33.0, released on 2024-12-17, so that is the earliest release with the Vertex feature you're after.